**Deny Connector Request endpoint (Claude API)**

Deny Connector Request is the Claude API call `POST /v1/organizations/connector_requests/{directory_connector_id}/deny`. It denies the organization's Connector Request for one directory connector, meaning one listing in the connector directory. A Connector Request gathers what the organization's current members asked for regarding that connector, so a single call denies every member who is waiting on it. The endpoint belongs to the Connectors API, which is in beta, needs the header `anthropic-beta: ce-connectors-2026-09-16`, and serves Claude Enterprise organizations only. Claude Platform (Claude Console) organizations and organizations with HIPAA readiness enabled cannot use it.